**Q: Aren't all of Voyage AI's models hosted-only? I spotted "nano" in a list and guessed it was just a cheaper API tier.**

`voyage-4-nano` works the other way around. It is an open-weight model released under the Apache 2.0 license. You download it from Hugging Face, at `voyageai/voyage-4-nano`, and run it yourself. The Atlas Embedding and Reranking API does not serve it, so it can't act as a lower-cost tier of that API.

Watch the vector size too. `voyage-4-nano` defaults to 2048 dimensions, whereas `voyage-4-large`, `voyage-4`, `voyage-4-lite`, and `voyage-code-4` default to 1024. It also supports 256, 512, and 1024 dimensions and has a 32,000-token context length. If you were looking for a model optimized for latency and cost, that description belongs to `voyage-4-lite`.